URL-based files are judged by content in the Claude API's prefix check, the test that earlier history is unchanged on models with preserved thinking. The API fetches the file and compares the bytes, so the address itself may differ between requests. Replacing an expired signed URL with a fresh one for the same file causes no problem. A URL whose content can change is unsafe, because different bytes count as a change to an earlier message; such a file should go as a `file_id` or base64 from the first request.